"Treat metadata as a first-class product" is advice from Anthropic's data team in its June 3, 2026 article on self-service analytics with Claude. The team notes that coding agents perform well partly because codebases are legible, with READMEs, type signatures and docstrings. A data warehouse can be just as legible, the team argues, but only if its metadata is maintained with the same rigor as the transformations themselves. That metadata covers column and table descriptions, canonical metric definitions, grain documentation, valid value ranges, lineage, ownership and model tiering.